To load persistent UI data or to store it, a listener in the email-agent demo (anthropics/claude-agent-sdk-demos) has one call for each direction under the demo's UI State and Components Specification. Loading needs only the state ID, and the TypeScript handler must allow for a `null` result, since the return type is `Promise<T | null>`. Storing needs the state ID and the data and returns `Promise<void>`. These calls are `context.uiState.get<T>(stateId)` and `context.uiState.set<T>(stateId, data)`, where `context` is the listener's `ListenerContext`.

```typescript
const stateId = 'financial_dashboard';
const state = await context.uiState.get<FinancialDashboardState>(stateId);
if (state) {
  await context.uiState.set(stateId, state);
}
```